**Opening the feedback dialog in the VS Code extension**

The VS Code extension for Claude Code has a feedback dialog of its own. To reach it from the prompt, on Claude Code v2.1.229 or later, type `/bug`. The same command elsewhere in Claude Code starts the usual report flow for bugs and shared conversations, but the extension substitutes its own dialog, so a VS Code user should expect that dialog to appear.